The error handling pattern in the Zoom plugin's guide to the Zoom Video SDK for Web puts the `client.join()` call inside try/catch. The catch block switches on `error.type`, logs `error.reason` for each of the known types, and logs the whole error object in the default case.

```javascript
try {
  await client.join(topic, signature, userName, password);
} catch (error) {
  switch (error.type) {
    case 'INVALID_PARAMETERS':
      console.error('Invalid join parameters:', error.reason);
      break;
    case 'INVALID_OPERATION':
      console.error('Duplicate operation:', error.reason);
      break;
    case 'INTERNAL_ERROR':
      console.error('Service unavailable:', error.reason);
      break;
    default:
      console.error('Join failed:', error);
  }
}
```